Marco, a warehouse operations lead, asked for a daily update built from his Slack messages and wondered how Claude would know which messages were his, since he never typed an account identifier. The `standup` command in the partner-built Slack plugin (repository anthropics/knowledge-work-plugins) handles this in its first step. It tells Claude to call the tool `slack_read_user_profile` with no `user_id`, which returns the profile information of the current user, including the user ID and display name.

Both values are used later. The user ID fills the search filter `from:<@USER_ID>`, which limits the message search to what Marco himself wrote. The display name goes into the heading of the finished update, which follows the pattern `*Standup for <display name> — <today's date>*`.